A backend developer is designing a database table to hold a local copy of her organization's bot identities from Claude. She needs to know which columns to plan for when she fetches one.

The Claude API's Get Service Account endpoint, `GET /v1/organizations/service_accounts/{service_account_id}`, returns a `ServiceAccount` object, which represents a named non-human identity in the organization. Its example 200 response contains eleven fields. Five describe the identity: `id`, `name`, `description`, `organization_role` and `type`. The other six come in pairs of a timestamp and an actor ID: `created_at` with `created_by_actor_id`, `updated_at` with `updated_by_actor_id`, and `archived_at` with `archived_by_actor_id`.

She can use those names as a starting point for her columns. To see a real record, she calls the endpoint with an OAuth access token carrying the `org:admin` scope, since Admin API keys are not accepted.